Out of the box, telemetry from Claude for Government products carries no captured content. An agency that wants content in its own collector can pick from **Prompts**, **Claude's responses**, **Tool inputs**, **Tool results**, and **Full requests and responses**. Anthropic never receives what is selected; the agency's collector is the sole destination. Administrators make the choice for all products on the **Config** page of the admin portal, in the setting named **Telemetry content capture**.